**Inline `mcpServers` in a Claude Code plugin manifest**

`mcpServers` is the key in a Claude Code plugin's `plugin.json` under which an MCP server can be defined inline. Each entry is named, and the one below gives a `command` to run along with its `args`. To refer to a file that is part of the plugin, the entry uses the `${CLAUDE_PLUGIN_ROOT}` variable at the start of the path:

```json
"mcpServers": {
  "deploy-api": {
    "command": "node",
    "args": ["${CLAUDE_PLUGIN_ROOT}/server.js"]
  }
}
```

This defines a server called `deploy-api` that runs the plugin's `server.js` with `node`.